Visitors to a science museum get exhibit explanations from an audio-guide app that calls Claude Models on Google Cloud (Google managed). The developer plans a move to Claude in Microsoft Foundry and wonders whether the same company's retention rules will apply afterward.

They won't, because the data processor (the party that handles the request data) changes. On Claude Models on Google Cloud (Google managed), and also on Amazon Bedrock, the cloud provider is the data processor, and that platform's own data retention and compliance documentation describes the equivalent controls. On Claude in Microsoft Foundry, Anthropic is the data processor. Anthropic also holds that role for the Claude API (`api.anthropic.com`), Claude Platform on AWS, and Claude Models on Google Cloud (Anthropic managed).

After the move, the developer consults Anthropic's retention documentation. Google Cloud has both variants, so the label "Anthropic managed" or "Google managed" decides which documentation applies there.